**External keys and their neighbors on Claude's cloud platforms**

A customer-managed encryption key (CMEK) is represented in the Claude Admin API as an external key. Both Claude Platform on AWS and Claude Models on Google Cloud (Anthropic managed) handle external keys at `/v1/organizations/external_keys`, but the procedure differs.

On AWS, the operations are register, get, list, update and delete. Validation happens when a key is attached to a workspace. On Google Cloud, the operations are create, get, list, update and delete, and verifying and attaching a key follows the CMEK setup procedure for Google Cloud KMS.

Keys attach to workspaces, and both platforms support create, get, list, update and archive on `/v1/organizations/workspaces`. They also share the telemetry destination endpoints and the beta Usage and Cost Analytics paths, `/v1/organizations/analytics/usage` and `/v1/organizations/analytics/cost`. Every such request uses the platform's credentials in place of the usual Admin API credentials and goes to the platform's base URL; for Google Cloud, that means the organization-level base URL.

The AWS surface is a closed list of five groups:

1. Workspaces
2. External keys
3. Telemetry destinations
4. Compliance settings
5. Usage and Cost Analytics (beta)

Endpoints for members, invites and API keys fall outside that list.

The fourth group concerns the Compliance API, which retrieves an organization's audit and activity data. On AWS, get and update on `/v1/organizations/compliance_settings` read and change the Compliance API setting. A separate limit matters away from the cloud platforms: a Console Admin API key reaches only part of the Compliance API, so compare key types before depending on one for that data.